Time off is among the HR topics that users can ask Claude about through one Claude Marketplace plugin, whose tool names call it "time away". The set includes `get_time_away_balance`, `get_time_away_days_grants`, `get_time_away_holidays` and `get_time_away_bookings`, together with `get_time_away_reasons`, `get_time_away_reason_policies`, `get_time_away_policy_assignments` and `time_away_insights`. Attendance has a single tool, `get_attendances`. These nine tools are part of Shapes MCP, the connector offered by the Shapes plugin.